**Sandbox pods won't start after a release upgrade**

An online retailer runs a catalog-cleanup agent on self-hosted Claude Managed Agents with Kubernetes sandboxes. The agent takes product sheets and returns corrected ones as files. The team's upgrade script, written before file handling was enabled, rebuilt the usual images under a new tag, and sandbox pods now fail to start.

The script skipped `cma-filesync`, the image of the extra container that copies files in and out of each sandbox pod for the Files API (in preview on self-hosted servers). Once copying is on, sandbox pods can't start without that image, so every upgrade has to include building it again from the new archive. The retailer should add this command to its script, run from the archive's top directory with the same variables as the other images:

```bash
docker buildx build --platform "$PLATFORM" -f kubernetes/filesync/Dockerfile -t "$REGISTRY/cma-filesync:$TAG" --push .
```